Before any SOX 404 sample is drawn, the key controls in the selected area have to be identified and laid out. Each one gets a row giving its number, its description, whether it is manual, automated or IT-dependent, how often it runs (daily, weekly, monthly, quarterly or annual), its key or non-key status, a high, medium or low risk rating, and its assertion. Claude is instructed to present this control matrix by the sox-testing skill in Anthropic's Finance & Accounting plugin.